**Calling Claude through the company's cloud provider**

Rashid is a platform engineer at a retailer. One division buys its models through Amazon's cloud and another through Vertex, and both write Java. He also wants some requests where Claude answers without invoking any of the functions it has been given.

Anthropic Java SDK 0.6.0, released on 2025-03-05, added client support for Amazon Bedrock and Vertex. On the API side, it added support for disabling tool calls. The release included a breaking change, a refactor of the multipart form-data implementation, so Rashid retests code that depends on it.

He sets 0.6.0 as the minimum version for both divisions. Related additions came later: the Vertex global region endpoint in 2.2.0 (2025-07-18) and Bedrock authorization using API keys in 2.7.0 (2025-09-10).